**Two ways to dispose of thinking blocks after a summary**

An application that uses threshold compaction (a beta Messages API feature that summarizes older context at a token threshold) can reinsert recent turns after the `compaction` block. Reinserted assistant turns may hold `thinking` and `redacted_thinking` blocks, which Claude wrote with the full history present. On models with preserved thinking, such blocks fail the prefix check once a summary has replaced that history, and a failed check can cause a 400 error. Either the application or the API has to remove them.

| | Strip in your code | Let the API drop them |
|---|---|---|
| Mechanism | Filter both block types from assistant turns | Set `prefix_mismatch_behavior` to `"drop_block"` in the thinking block binding settings |
| Extra beta header | None | `thinking-binding-controls-2026-08-01` |
| Claude Sonnet 5.5, Claude Haiku 5.5 | Required with any thinking setting other than adaptive | Works only with `thinking: {"type": "adaptive"}` |

In Python, the filter for one assistant message is short:

```python
content = [
    block for block in message["content"]
    if block.type not in ("thinking", "redacted_thinking")
]
```

Text and tool blocks pass through exactly as they were. One cleanup step remains: an assistant turn that held only thinking blocks is now empty, and it is dropped from the message list.

For the API route, the setting's spelling follows the SDK language. Java and PHP write `prefixMismatchBehavior`, while C# and Go capitalize the first letter, `PrefixMismatchBehavior`. The value `"drop_block"` and the beta header are both needed for the API to drop the blocks.